**Q: Which Gusto calls does payroll-prep use to stage an approved run?**

Three, in sequence. After the owner approves, the payroll-prep skill in Anthropic's small-business plugin has Claude call `list_payrolls` filtered to `processing_statuses: unprocessed`, with an `end_date` set a few weeks ahead. The forward date matters because the tool's date filter applies to the pay period, and a bare call can miss a period that has not ended yet. Claude picks the payroll with the nearest check date and reads it with `get_payroll`. It then writes the approved hours, PTO and any bonus lines with `update_payroll`. The owner submits the run afterward in Gusto.